To see which workload identity federation rules exist in an organization, send a GET request to `/v1/organizations/federation_rules` on the Claude API. The reply holds the organization's rules in a `data` array, one page at a time. This operation is named List Federation Rules. Authenticate it with an `org:admin`-scoped OAuth access token, because an Admin API key will not work for it.